A fund administrator has taken on a new client entity and wants everything set up in TRES Finance from start to finish, without working out the sequence herself. The TRES Finance plugin for Claude Code provides `tres-onboarding`, a skill that orchestrates other skills and runs the full new-entity pipeline in this order:

1. Wallets upload
2. Data collection commit
3. Balance validation
4. Reconciliation gaps
5. Cost basis, through `tres-cost-basis`
6. Export and import of contacts for counterparties
7. Rollup rules

One condition applies: the skill is meant to run only when the user explicitly asks for full onboarding. A request just to add wallets would not meet it, so the administrator should state plainly that she wants full onboarding for the new entity.